Who decides where the prompt cache marker goes in a Claude API request sent from PHP? The Anthropic PHP SDK allows either answer. A developer who wants a particular block marked adds a `cacheControl` key to that block. A developer who is content with the last cacheable block can leave the blocks alone and hand `$client->messages->create(...)` the top-level `cacheControl:` argument.

```php
$message = $client->messages->create(
    model: 'claude-opus-5-6',
    maxTokens: 16000,
    cacheControl: ['type' => 'ephemeral'],
    system: [['type' => 'text', 'text' => $longSystemPrompt]],
    messages: [['role' => 'user', 'content' => 'List the open questions']],
);
```